**Design note: a product description job on the Message Batches API in C#**

Our job asks `claude-opus-5-6` for descriptions of catalog items, using the Anthropic C# SDK, with `client` as the `AnthropicClient`.

*Submission.* All items go into one call to `client.Messages.Batches.Create`, as entries in the `Requests` property of `BatchCreateParams`. An entry pairs a `CustomID` string with a `Params` object holding the model, token limit and messages. We build the `CustomID` from the item number, because results may arrive in any order and that string is how a result is traced to its request.

```csharp
var batch = await client.Messages.Batches.Create(new BatchCreateParams
{
    Requests =
    [
        new()
        {
            CustomID = "item-42",
            Params = new()
            {
                Model = "claude-opus-5-6",
                MaxTokens = 1024,
                Messages = [new UserMessageParam { Content = "Describe a ceramic mug." }],
            },
        },
    ],
});
```

*Waiting.* The job sleeps for 60 seconds, reloads the batch and repeats until `ProcessingStatus` equals "ended":

```csharp
while (batch.ProcessingStatus != "ended")
{
    await Task.Delay(TimeSpan.FromSeconds(60));
    batch = await client.Messages.Batches.Retrieve(batch.ID);
}
```

*Outcomes.* Items from `client.Messages.Batches.ResultsStreaming(batch.ID)` carry a `Result` with four picker methods, and the job gives each a destination:

- `TryPickSucceeded`: save the description against the catalog item.
- `TryPickErrored`: after `item.Result.TryPickErrored(out var failed)` returns true, log `failed.Error.Error.Type.Raw()` as the error type.
- `TryPickCanceled`: record the item as canceled.
- `TryPickExpired`: record the item as expired.

The final report lists every `CustomID` under one of these four headings.